Claude Haiku 4.5 stayed available in several places after it left Claude's model selector, the menu for choosing a model, for Free, Pro, and Max users on Oct 29, 2026. Anthropic's changelog entry of that date listed three: Claude Code, the Team and Enterprise plans, and the Claude Platform API.